The receiver for a podcast-transcript tool currently listens on plain HTTP at port 8080, under a hostname that only resolves inside the office. Its author wants Anthropic to call it when an agent finishes running and waits for input.

A Claude Managed Agents webhook endpoint (beta on the Claude API and Claude Platform on AWS, header `managed-agents-2026-04-01`) has three parts, and the first rules out this setup:

* **URL:** it must be HTTPS on port 443 with a publicly resolvable hostname.
* **Event types:** the list of `data.type` values the endpoint receives, such as `session.status_idled`. Types that aren't on the list aren't delivered.
* **Signing secret:** a 32-byte secret with the prefix `whsec_`, generated at creation.

The secret is displayed only once. Store it securely when the endpoint is created, because verifying deliveries depends on it.